Prompt caching supplied most of the saving on Anthropic's 20-issue triage job with Claude Sonnet 5, and input trimming added more. With caching off, a run cost $3.36 USD. Caching alone brought that to $0.57 USD. Adding input trimming, meaning image resizing and tool search, brought it to $0.42 USD, for a total reduction of 88% (87.5% from the unrounded means). On the job's long variant, input trimming moved the cached cost from $1.38 USD to $1.09 USD, a 21% cut.